**I tried AI for a worksheet yesterday, and the first result was pretty far off. Did I just write a bad prompt, or is this normal?**

It is normal. Claude Academy's "AI Fluency for K-12 Educators" course says a first prompt rarely nails it. The course teaches the Description-Discernment loop, where you describe what you want, the model responds, you judge what is useful, and you describe again. That loop is iterative by design.

Use the off-target worksheet as information, because the course's advice is to refine using what each response teaches you. If the directions ran too long, say so in the next prompt. If the questions missed your learning objective, name the objective. Then review the new draft in the same way.